**Q: Is `anthropic-thinking-prefix-mismatch` a supported part of the Claude API? I'd like to make it a required field in our response model.**

Make it optional. Anthropic has not published this response header, and it may change or stop without notice, so use it when it is present and never depend on it.

It accompanies some Messages API responses that report a dropped thinking block, or a 400 when `prefix_mismatch_behavior` is `"error"`, on preserved-thinking models such as Claude Fable 5.2. Two fields are hints: `pattern` gives the shape of the history edit, in the same words as the request-diff script `prefix_diff.py`, and `changed_validated` gives the first changed path in the request. For a dependable report, read the body field `input_transformations`, sent with the beta header `thinking-binding-controls-2026-08-01`.